The `content` field of an input message in the beta Claude Messages API takes one of two forms: a single string, or an array of content blocks in which each block has a `type`. The string form is shorthand for an array holding one block of type `"text"`. These two messages are therefore equivalent:

```json
{"role": "user", "content": "Hello, Claude"}
```

```json
{"role": "user", "content": [{"type": "text", "text": "Hello, Claude"}]}
```